Working in Adobe, Atlassian or another partner's app without leaving Claude for a different tab is possible because partners can place their apps directly inside Claude. Ordinary connectors let Claude reach context held in outside tools, and Anthropic describes this embedding as taking them further. The capability came with Anthropic's upgrade to the feature it calls interactive connectors.